**Data residency on an external key config**

Data residency for a Claude API external key config has a single supported value, `us`, with null also accepted in the request. Any change to it has to happen before a workspace references the config, because it is locked from then on. When calling `POST /v1/organizations/external_keys/{external_key_id}` (Update External Key), the optional body field that carries this residency setting is `geo`.

```json
{
  "geo": "us"
}
```